Level 2 instructions, in an Agent Skill on Claude Platform, are the main body of the Skill's `SKILL.md` file. A Skill is a directory that packages expertise for Claude, and this body is where its procedural knowledge lives: workflows, best practices and guidance. Claude does not load it at startup. It enters context when the Skill is triggered, and its token cost is under 5k tokens.